Before choosing how a Claude Managed Agents agent (beta) will talk to a Model Context Protocol (MCP) server, check whether Anthropic can reach that server over HTTP. Two routes count: a directly reachable endpoint, or one made reachable through an MCP tunnel. The check matters because one integration path makes its connections from Anthropic's side, and it works only when one of those routes exists. That path is the MCP connector.